A product that executes untrusted code for many users may want each credential to touch only one user's sessions. With self-hosted Claude Managed Agents sandboxes (beta), the approach to consider is giving every trust boundary its own workspace and its own environment. It works because the environment service key covers a single environment's work queue, whereas a shared environment exposes all of its sessions to one key. Cloud platform workers authenticate with platform credentials instead. On Claude Models on Google Cloud (Anthropic managed), the worker's IAM role spans every workspace in the project, so separation there takes separate projects.